**Getting files and notebook cells into a Claude Code chat in VS Code**

Bringing material into a chat became more direct in the VS Code extension of Claude Code 2.1.331. Files in open editor tabs lead the @ file menu, most recently used on top. Right-clicking a changed file in the Source Control view offers "Add to Chat". To attach a notebook cell along with its outputs or error, the cell menu has an entry called "Add Cell to Chat".